# How to page through organizations with curl in the Compliance API

These steps retrieve the results of the Compliance API's `GET /v1/compliance/organizations` endpoint from a shell.

**1. Send the first request.** Put a compliance API key in the environment variable `ANTHROPIC_COMPLIANCE_API_KEY` and send it as a bearer token:

```bash
curl https://api.anthropic.com/v1/compliance/organizations \
    -H 'anthropic-version: 2026-10-21' \
    -H "Authorization: Bearer $ANTHROPIC_COMPLIANCE_API_KEY"
```

The endpoint takes an `anthropic-version` header, which is a string, set here to `2026-10-21`. It also accepts an `x-api-key` string header. That one is optional, and the call above leaves it out.

**2. Choose a page size if you want one.** The optional `limit` query parameter caps how many organizations come back. It accepts values from 1 through 1000. Leaving it off gives 1000, so the default is already the ceiling, and setting `limit` is only useful for asking for smaller pages.

**3. Look for more results.** The response includes `has_more`, a boolean that reports whether records remain, and a token in `next_page`.

**4. Request the following page.** Copy the `next_page` value unchanged into the `page` query parameter. This call asks for up to 100 organizations from the page that the token identifies:

```bash
curl -G https://api.anthropic.com/v1/compliance/organizations \
    --data-urlencode "limit=100" \
    --data-urlencode "page=$NEXT_PAGE" \
    -H 'anthropic-version: 2026-10-21' \
    -H "Authorization: Bearer $ANTHROPIC_COMPLIANCE_API_KEY"
```

Here `$NEXT_PAGE` holds the token from the previous response. The field is named `next_page` when it is received and `page` when it is sent.

**5. Repeat.** Carry each new `next_page` token into the next request until `has_more` is false.